**Organization-level refusals of `!fast`**

`@Claude !fast`, the Claude Tag command for faster output at a higher cost per token, can be declined because of organization settings. Two replies signal this:

* `Fast mode isn't turned on for this organization. An organization owner can turn it on.` Ask an Owner to allow fast mode.
* `Fast mode can't be changed for organizations with restricted compliance settings.` The organization's compliance settings don't permit fast mode, so continue working at standard speed.